**Planning memo: a faster, cheaper research assistant on the Claude API**

Our research assistant is judged on accuracy, cost per task and how long users wait. Two levers affect both cost and time, and we will test them separately on the eval.

**Lever one: lower effort.** Effort is the `output_config.effort` setting, on models that expose it, that scales thinking and tool-call depth. Research and knowledge work showed nearly flat curves in Anthropic's published runs:

- `high` delivered no measurable gain over `medium`.
- `medium` reached the same accuracy as `high` at noticeably lower cost.
- `low` removed a third to a half of the cost per task and lost a few points.

Reduced effort also runs faster, which helps with waiting time. These numbers are directional, so we will run our own sample at each level that our model accepts.

**Lever two: time awareness.** Since wall-clock time matters to us, we can tell Claude so and show it how much time has elapsed. The published runs that did this completed sooner and at lower cost per task, with a small loss in score. We need to measure that loss on our own questions before accepting it.

The implementation rule for the clock concerns placement. It goes into a new message appended after the most recent user message, in the form of a mid-conversation system message if our model accepts one. The `system` prompt is never rewritten to carry it.

**Reporting.** For each change we will list accuracy, dollars per completed task and seconds per task side by side, then keep or revert it.